"The vulnerability detection agent" is a Claude Cookbook tutorial published on April 22, 2026. It uses the Python Claude Agent SDK with the model `claude-opus-4-7` to build a vulnerability-discovery agent. The agent threat-models a C target, hunts memory-safety bugs with built-in file tools, and triages what it finds into a structured report. Readers need Python fundamentals, including async/await, and enough C to read a 45-line file and recognize a `memcpy`. Anyone who points the agent at a real target must have authorization to assess that code.